`/audit-ssl` is a slash command in the Zscaler plugin for Claude that audits the SSL inspection rules of ZIA, Zscaler's internet access product. The command lists rules by action, and the actions are `INSPECT`, `DO_NOT_INSPECT`, `DO_NOT_DECRYPT` and `BLOCK`. Beyond the listing, it identifies bypasses and assesses risk.